**Questions and answers about the Sendcloud plugin for Claude**

*Where is the plugin listed, and how is it presented?*
Its page is claude.com/marketplace/plugins/sendcloud-mcp, part of the Claude marketplace on claude.com. The tagline there reads "Manage your shipping without leaving the chat." According to the listing, Sendcloud is Europe's leading shipping platform and 30,000+ merchants trust it.

*Does it have a tool for duties and taxes?*
Yes. The tool list includes `duties-and-taxes_Create_a_duties_and_taxes_calculation`.

*What does it offer for checkout?*
Two tools under the dynamic-checkout prefix deal with delivery options. Their names differ only in the verb: `dynamic-checkout_checkout_api_get_delivery_options` and `dynamic-checkout_checkout_api_post_delivery_options`.

*Can it work with event subscriptions?*
The event-subscriptions tools cover both connections and subscriptions, and each can be fetched, listed, patched or deleted. For example, `event-subscriptions_scp_get_list_connections` lists connections, `event-subscriptions_scp_patch_subscription` patches a subscription, and `event-subscriptions_scp_delete_connection` deletes a connection.

*Which tools appear under the auth, carriers-dp and compat prefixes?*
One tool is shown for each. The auth tool is `auth_OAuth2TokenExchange`, the carriers-dp tool is `carriers-dp_scp_post_dp_carrier_finalize_order`, and the compat tool is `compat_scp_post_compat_shipping_options`.